**Q: Turning a picture of a metal part into a CAD file sounds hard, so surely that needs an agent, not a workflow?**

The deciding factor is how well you understand the task, and here you understand it well. An "Image to CAD" app, where users drop in an image of a metal part and get a STEP 3D model file, suits a workflow: a series of calls to Claude following predetermined steps.

You have a good idea of exactly what to do once a user supplies an image file: describe it, model it with CadQuery, render it, grade the rendering. All of that can be written in code as a predefined sequence. An agent, where Claude gets a goal and tools, is for when you're unsure what the task or its parameters will be.